With import turned on, Claude Desktop on 3P (third-party deployments) by default prompts a user on a new chat or task only if it finds earlier Claude sessions. That default is `detect`; the value `show` displays the prompt always, and `off` is the third option. The attribute holding this choice is `bannerBehavior`, one of five children, beside `enabled`, `allowedOrganizationUuids`, `automatic3pImport`, and `exportEnabled`, of the object that governs importing Claude.ai chats and projects and the device's earlier sessions. That object is the `claudeAiImport` key, supported since 1.10628.0.